**Which model scans a large skill in Claude Desktop on 3P**

Suppose an organization's model list for Claude Desktop on third-party (3P) offers both Claude Opus 5.5 and Claude Sonnet 5.6, and a user saves a larger skill with skill scanning turned on. The security scan goes to Claude Opus 5.5, because the app's preference runs from Claude Opus 5.6 to Claude Opus 5.5, then Claude Sonnet 5.6, then Claude Sonnet 5.5. These four are called the models that allow larger skills. The two 5.6 models don't qualify in versions earlier than Claude Desktop 19.56994.0.